**Adding and editing contacts on a Zoom Contact Center campaign contact list**

A new contact is added to a campaign contact list by sending POST to `/contact_center/outbound_campaign/contact_lists/{contactListId}/contacts`, which the Zoom Contact Center API calls `createCampaignContactListContact`. Reading the list's contacts uses GET there (`listCampaignContactListContacts`), and updating a batch of them uses PATCH (`Updateabatchofcontactsonacampaigncontactlist`). For one contact only, the path gains `/{contactId}` at the end and takes GET, PATCH or DELETE to get, update or remove that contact. The partner-built Zoom plugin in anthropics/knowledge-work-plugins lists these under the Campaigns tag.